When a new engineer joins Sofia's product squad, she wants a tool to give that person access to the team's brainstorming board, and to take a departing colleague off it.

The Zoom Whiteboard API handles this with its Collaborator endpoints, listed in the Whiteboard reference of the Zoom plugin, a partner-built Claude plugin in Anthropic's knowledge-work-plugins repository. The path uses the singular word `collaborator`:

```
GET    /whiteboards/{whiteboardId}/collaborator
PATCH  /whiteboards/{whiteboardId}/collaborator
POST   /whiteboards/{whiteboardId}/collaborator
DELETE /whiteboards/{whiteboardId}/collaborator/{collaboratorId}
```

GET returns the collaborators of a whiteboard and PATCH updates them. POST, whose operation ID is `AddAWhiteboardCollaborator`, shares the whiteboard to new users or team chat channels, so it is the call for the new engineer. For the departure, Sofia's tool sends DELETE with the collaborator's ID appended, which removes that collaborator from the whiteboard.